Splitting a group holiday's costs across currencies and partial stays takes several steps, so the developer of an expense-sharing app on Claude Haiku 4.5 wants the model to reason before answering. A setting copied from a project on a newer model, `{"type": "adaptive"}`, comes back with a 400 error.

Claude Haiku 4.5 and Claude Opus 4.5 don't support adaptive thinking. On these two models, thinking comes from extended thinking, in which Claude thinks against a token budget. The Messages API request sets the `thinking` type to `"enabled"` and includes `budget_tokens`, which is required:

```json
{
  "thinking": {"type": "enabled", "budget_tokens": 4000}
}
```

Leaving the field out gives no thinking on Haiku 4.5 or Opus 4.5, and neither does `"disabled"`. Extended thinking is deprecated, and newer models such as Claude Haiku 5.5 reject `"enabled"` with a 400 error.